Designing the chat screen for a community theater's ticket-sales assistant, a developer gets stuck on one question: what should people see when the agent does something other than talk?

Three chat quickstarts for Claude Managed Agents (beta), in the `anthropics/claude-quickstarts` repository, each answer differently. All rely on a managed session, the server-side agent instance that streams events to the front end.

The Chat SDK app in `managed-agents/chat-sdk` shows a live feed of tool calls while the reply streams. The assistant-ui app in `managed-agents/assistant-ui` turns the session event log into messages and tool cards. The CopilotKit app in `managed-agents/copilot-kit-ag-ui` has custom tools that render interactive charts inline in the conversation.

A box-office manager who wants to watch progress is served by the feed or the cards. If the goal is exploring sales by performance night, the CopilotKit app's inline charts are the pattern to copy.